**Our worker key showed up in a CI log, but no warning came from Anthropic. Safe to keep it?**

*Someone printed `ANTHROPIC_ENVIRONMENT_KEY` during a build for our self-hosted Claude Managed Agents setup. Nothing looks odd so far, and I'd rather skip the redeploy.*

Replace it now. Silence from Anthropic tells you nothing here: Anthropic can detect anomalous usage patterns, but it cannot know that your key was compromised. The value you printed is the environment service key for self-hosted sandboxes in Claude Managed Agents (beta). It authorizes polling your environment's work queue and submitting results back to sessions. Suspicion of a leak is reason enough to act, so revoke the key and generate a replacement immediately. Put the new key in a secrets manager, and keep it out of environment files and sandbox images.